`CacheControlEphemeral.Ttl` holds the time-to-live (TTL) constants for prompt caching in the Claude Java SDK. Its values `TTL_1H` and `TTL_5M` are passed to `.ttl(...)` on `CacheControlEphemeral.builder()`. Calling `.ttl(...)` is optional, so a cache control object can also be built without it. The class is imported from `com.anthropic.models.messages`.

```java
import com.anthropic.models.messages.CacheControlEphemeral;

CacheControlEphemeral cache = CacheControlEphemeral.builder()
    .ttl(CacheControlEphemeral.Ttl.TTL_1H)  // optional; also TTL_5M
    .build();
```